Ayesha, a software tester at a payroll startup, runs her Claude API test suite from a café instead of the office. Calls that passed yesterday at her desk are now forbidden, although nothing in the code has changed.

The responses carry HTTP status 403 and the error code `ip_not_in_allowed_range`. In the Claude API beta reference, this code means the organization's IP allowlist, its list of permitted network addresses, is enforced, and the request came from an address outside it or from an unknown address. The allowlist has to be enforced for the code to appear, and either kind of address triggers it. Ayesha's location changed, so her requests now arrive from an address the allowlist does not accept.

Her tests can recognize the case through the `details` field, a `BetaIPNotInAllowedRangeErrorDetails` object whose `error_code` is `"ip_not_in_allowed_range"`.